A developer of a publisher's internal manuscript indexing tool opens Anthropic's Verification Portal to apply for Enterprise Frontier Safeguards (EFS, in beta) and can't find the form. A button labeled **Set up organizations** sits where he expected it.

Nothing is broken. When the portal shows a button such as **Set up organizations** or **Accept terms** in place of the application, the company is already eligible, and he can go to Finish setup, the step that follows approval.

A developer at another company does see the form and submits it. She can tell whether it went through by what appears next. A submitted application's page shows **In review**. If a message says instead that the organization isn't eligible yet, the portal didn't send the application, so no decision follows and waiting for one would be pointless.